**Where the message format goes in Go requests**

From release 1.20.0 of `anthropic-sdk-go` (2026-01-29), a request's message format is sent inside `output_config` rather than in `output_format`. The move came in the same Anthropic Go SDK release that brought Structured Outputs to the Messages API. Go developers had already been able to try the capability earlier, through the structured outputs beta that release 1.18.0 introduced on 2025-11-14.